Amara likes keeping logic in one place. While refactoring, she notices that two teardown chores live in a YAML file instead of the main TypeScript program, and she drafts a change to move them in with the rest.

In Claude Code Action (repository anthropics/claude-code-action), that split is deliberate, and the repository's CLAUDE.md lists it among the things that will bite a contributor. The GitHub App token is obtained early in a run and revoked in a separate `always()` step in `action.yml`. SSH signing cleanup is likewise its own `always()` step there.

The reason is crashes. `run.ts` is the action's single entrypoint, and if token revocation were moved into it, the revocation wouldn't run when the process crashes. The same holds for SSH signing cleanup. Amara should drop that part of her refactor and leave both chores as `always()` steps in `action.yml`.